`scope` is a read-only String on the `anthropic_beta_environment` data source in the Anthropic Terraform provider, which is in public beta. It reports the visibility scope of the environment and has two available values. With "organization", the environment is visible to all accounts. With "account", it is visible only to the account that owns it.

```text
scope (String): "organization" | "account"
```